# Environments in the Anthropic Go SDK

The Anthropic Go SDK (anthropic-sdk-go) groups its environment methods under `client.Beta.Environments`, which belongs to the SDK's beta namespace. Six methods act on environments themselves, and each takes a `context.Context` first and returns a result together with an `error`.

Two of them address the collection at /v1/environments. `New(ctx, params anthropic.BetaEnvironmentNewParams)` sends POST and creates an environment, returning `*anthropic.BetaEnvironment`. `List(ctx, params anthropic.BetaEnvironmentListParams)` sends GET and returns `*pagination.PageCursor[anthropic.BetaEnvironment]`.

The other four name one environment through an `environmentID` string. `Get(ctx, environmentID, query anthropic.BetaEnvironmentGetParams)` and `Update(ctx, environmentID, params anthropic.BetaEnvironmentUpdateParams)` share the path /v1/environments/{environment_id}, the first with GET and the second with POST, and both yield `*anthropic.BetaEnvironment`. Deleting and archiving are distinct operations. `Delete(ctx, environmentID, body anthropic.BetaEnvironmentDeleteParams)` sends DELETE to that same path and has a result type of its own, `*anthropic.BetaEnvironmentDeleteResponse`. `Archive(ctx, environmentID, body anthropic.BetaEnvironmentArchiveParams)` sends POST to /v1/environments/{environment_id}/archive and hands back an `*anthropic.BetaEnvironment`.

One level down, `client.Beta.Environments.Work` covers an environment's self-hosted work with eight methods. They divide by the string that follows `ctx`:

| String argument | Methods |
|---|---|
| `environmentID` | `List`, `Poll`, `Stats` |
| `workID` | `Get`, `Update`, `Ack`, `Heartbeat`, `Stop` |

The five methods in the second row have URL paths that contain {environment_id} as well as {work_id}, yet their single string argument is the work ID. `Get` and `Update` therefore expect an environment ID when called on `client.Beta.Environments` and a work ID when called on `client.Beta.Environments.Work`.